**A lookup table keyed on a title**

An esports league has an agent compile match recaps every week. The developer picks an icon and a results folder by testing whether the job's title equals "Weekly recap." One week the title reads "Recap the spring semifinals," echoing the organizer's message, and nothing matches.

In Claude Managed Agents (beta), the title comes from the `workflow_run.created` event, which reports that the agent started a workflow run (one execution of a program it wrote to run many agents). The `name` and `description` of the run and of its phases are text the model wrote, so they can repeat words from your request. A run's `name` can also be one the server assigned.

Use these strings for display. For logic, key the run on `workflow_run_id` (`wrun_…`) and each phase on its `id` in `phases`.